A coding agent that began its task on Claude Sonnet 5.5 may need a different model halfway through without forgetting its earlier reasoning. The same need arises for sessions started on Claude Haiku 5.5, Claude Opus 5.5, Claude Opus 5, earlier Opus, Sonnet or Haiku models, Claude Fable 5, Claude Mythos 5, Claude Fable 5.1 or Claude Mythos 5.1. The `thinking` blocks from all of these survive a mid-conversation switch on the Claude API to either Claude Fable 5.2 or Claude Mythos 5.2, and those two also read one another's blocks.